To raise accuracy and reliability, a prompt can give Claude its own section for working through a problem systematically before it answers. Existing examples can then be extended with reasoning that matches the prompt's new structure. Anthropic built both steps into the Anthropic Console's prompt improver, announced in October 2024, and named them chain-of-thought reasoning and example enrichment respectively.